**Why would `Region` in my request not line up with our Claude tag key called `region`?**

The Claude Admin API matches project tags (a beta feature) exactly. Each name that you put in `tags` has to be identical to a tag key's `key`, letter case included, so `Region` and `region` are different names. Copy the `key` as it is spelled rather than retyping or capitalizing it.

Values get the same strict comparison. `emea` and `EMEA` differ, and so does text that looks the same but is encoded in two Unicode forms: those count as two separate values. If several systems send tags, have them agree on one spelling and one Unicode form.